**Pre-launch checklist for a tunneled connector in Claude Enterprise**

Work through these items before announcing to members that a private Model Context Protocol (MCP) server is available in claude.ai through a Claude Enterprise MCP tunnel.

- [ ] **The deployment method matches the environment.** The tunnel stack, a few containers that run in your network, is set up with Helm on Kubernetes or with Docker Compose on a Linux host.

- [ ] **Every route's scheme has been read.** A route points the stack's proxy at a server's internal HTTP or HTTPS URL. TLS protects each request from Anthropic as far as the proxy. Beyond it, a route with an `http://` URL carries traffic to the MCP server without encryption, so confirm that each such route is intended.

- [ ] **All four tunnel credentials are accounted for.** They are the connect token, the setup token, the proxy's server certificate, and the certificate authority (CA) that signs that certificate.

- [ ] **Expiry dates are recorded.** Both tokens and certificates expire, so someone needs to track the dates.

- [ ] **Slow tools tolerate a second run.** A call through the tunnel can be interrupted. For each long-running tool, such as one that rebuilds a search index, ask what happens if it is invoked again after an interruption, and change it until repeating it is safe.

- [ ] **The test came from Claude.** Only Claude can send requests to the tunnel domain, so a browser or `curl` cannot serve as the test.